**"Token not found" and "Token in wrong format"**

"Token not found" and "Token in wrong format" are two entries in the troubleshooting list of plugin-dev's MCP (Model Context Protocol) authentication reference for Claude Code plugins. The first is diagnosed by printing the environment variable and fixed by exporting it if the output is empty. The second happens when the Authorization header omits the `Bearer ` prefix.

```bash
# Check environment variable is set
echo $API_TOKEN

# If empty, set it
export API_TOKEN="your-token"
```

```json
// Correct
"Authorization": "Bearer sk-abc123"

// Wrong
"Authorization": "sk-abc123"
```